Sixty seconds of silence is how a museum's audio-guide tool decides that its script-writing agent has stopped. The timer sometimes fires too early, and it never explains what happened.

Claude Managed Agents (beta, header `managed-agents-2026-04-01`) announces the stop directly. When the session's event stream delivers `session.status_idle`, the agent has stopped and is waiting for input. The field `stop_reason.type` carries one of three causes. `end_turn` means the turn finished or was interrupted. `requires_action` means one or more tool calls need an answer. `budget_reached` means the session's tracked list cost reached its budget. A Python SDK loop can replace the timer:

```python
with client.beta.sessions.events.stream(session.id) as stream:
    for event in stream:
        if event.type == "session.status_idle":
            match event.stop_reason.type:
                case "end_turn":
                    print("Ready for the next exhibit")
                case "requires_action":
                    print("A tool call needs an answer")
                case "budget_reached":
                    print("Change or remove the budget")
```